A restaurant manager is drafting a staff rota policy in Claude Docs and wants to leave a note meant only for her head chef. She notices a ticked box near the button that posts the note and wonders whether she must untick it every time.

That box is the "Send to Claude" checkbox. It appears in the comment box, before the send button, wherever Claude is available in the doc. The checkbox starts out selected. From then on it stays the way she last left it in that doc, so clearing it once keeps it cleared for her next comments there, and selecting it again keeps it selected.

The remembered state belongs to that doc. When she comments in a different Claude Docs doc, she should check how the box is set before posting.